In a Messages API request, the text editor tool appears as one entry of the `tools` array. Two fields identify it. The `name` is `str_replace_based_edit_tool`, and the `type` is a versioned string such as `text_editor_20250728`. With this entry in place, Claude can ask to view and modify text files.

```python
tools=[
    {
        "type": "text_editor_20250728",
        "name": "str_replace_based_edit_tool",
    }
]
```

The snippet is the `tools` argument as written for the Anthropic Python SDK.